**Q: I assume I can put an Amazon Bedrock guardrail on just one of my Claude apps gateway Bedrock upstreams and leave the others alone. Correct?**

No, it is all or nothing. Claude Code 2.1.281 added a `guardrail` setting on the Claude apps gateway's Bedrock upstreams, the gateway's configured connections to Amazon Bedrock. The setting takes this shape:

```
guardrail: {id, version}
```

It applies the Amazon Bedrock guardrail to every request sent through those upstreams. The condition is that you set it on all Bedrock upstreams or on none of them. If your gateway has several Bedrock upstreams, add `guardrail` to each one, or leave it off everywhere.